Two conditions together make an otherwise permitted edit fail when a Claude turn is continued under the Resumable Messages beta. First, the edit, for example to `thinking.block_binding`, changes the blocks visible to Claude. Second, the resumption token being sent was issued when the turn stopped at the server timeout (the limit on how long the API works on one request) or at `max_tokens`. With both conditions met, the request returns `resumption_request_changed`.